Three offers sit in front of a purchasing agent. Two name different kinds of money, and the third gives bare numbers without saying which money it means. She wants to know which is cheapest.

The bid comparison in `supplier-quote-request`, a skill in Anthropic's claude-for-manufacturing plugin, will not produce that single ranking. The plugin's supplier-bid contract covers both cases: a bid whose `currency` field is null, and two currencies across the bids. The comparison performs no conversion. Each bid stays in the currency it stated, and bids in different or unstated currencies are not ranked against each other.

This follows the contract's rule that each value is what the supplier stated, with no defaults filled in. In its worked example, the emailed Example Metalworks bid is recorded with `currency: null`, and "currency" appears in that bid's `fields_missing` list.